**Controlling, equipping and inspecting a Claude Managed Agents session**

A developer who runs an agent with Claude Managed Agents faces three separate questions: what the agent may read, what it has to work with in its sandbox, and what it did during a session. Anthropic's Claude changelog entry of August 19, 2026, which applies to the API account type, touches on each of them.

The first question concerns the open web. The entry announced that developers can choose which websites an agent can read. They do so by setting allowed or blocked domains on two of the agent's tools, web search and web fetch.

The second question concerns memory stores in a self-hosted sandbox. When a session in such a sandbox attaches memory stores, the data moves in two directions. The worker downloads each store into the sandbox, and it syncs changes back. The changelog names three workers that behave this way: the Python worker, the TypeScript worker, and the Go worker.

The third question is answered in the Console. Its session viewer lets a developer see where a session's time and money went, and it has three parts. One is a timeline minimap. Another is the transcript, which is grouped by model request. The last is the Inspector panel, which covers cost, raw events, per-tool statistics, and per-thread activity. A developer who wants figures broken out by tool, or activity broken out by thread, finds both in the Inspector.